**My MCP tunnel deployment for Claude Platform has an `mcp-proxy` container, but the Helm values talk about a gateway. Am I missing a separate gateway service?**

Nothing is missing, because `mcp-proxy` and `mcp-gateway` are two names for one component, the proxy. That component routes tunneled requests to the MCP servers in your private network.

The name `mcp-proxy` is used for the image, the Compose service and the Helm container. The name `mcp-gateway` shows up in the config path inside the container, `/etc/mcp-gateway/config.yaml`, and in the Helm values prefix `gateway.config.*`. When you edit a `gateway.config.*` value, you are configuring the `mcp-proxy` container. This naming applies to MCP tunnels on Claude Platform, which are in research preview.